**Our finance team gets quarterly reports full of bar charts and tables. Is the Claude API's PDF feature any use for that, or is it meant for something else?**

That's one of its typical jobs. PDF support in the Claude API lets you ask Claude about anything in a PDF you provide: the text, the pictures, the charts, and the tables. Analyzing a financial report and making sense of its charts and tables fits squarely within that.

Teams also use it to pull key information out of legal documents, to help translate documents, and to turn the information in a document into a structured format. Your finance team could ask what a revenue chart shows, then ask for the numbers in a table to be returned in a structured form.